An accounts clerk at a furniture wholesaler sees a prompt: a helper agent wants to rewrite the supplier ledger file. She clicks Reject. The developer now has to turn that click into something the paused helper understands.

Claude Managed Agents (beta) takes the answer as a `user.tool_confirmation` event. It names the call through `tool_use_id` and gives the verdict in `result`, either `"allow"` or `"deny"`. With the Python SDK, where `event` is the tool-use event read from the session stream:

```python
confirmation = {
    "type": "user.tool_confirmation",
    "tool_use_id": event.id,
    "result": "deny",
}
client.beta.sessions.events.send(session.id, events=[confirmation])
```

The call came from a subagent's thread and was cross-posted to the primary thread with a `session_thread_id`, but that field is not sent back. The server works out the right thread from `tool_use_id` and routes the confirmation there.